Devi leads a platform team that already maintains organization-wide settings for Claude Code on Anthropic's side. After rolling out Claude Desktop on 3P with the Claude API as the inference provider (`inferenceProvider` set to `anthropic`), she wonders whether coding sessions in the desktop app know about those settings, or only about the configuration she deployed to laptops.

Code sessions do request them. With the Claude API as provider, a Code session in Claude Desktop on 3P also asks Anthropic for the Claude Code server-managed settings. The settings it requests belong to the organization that owns the credential in use, so Devi should check which organization her static key, credential helper or Claude Console sign-in belongs to when she looks for the settings that a session receives.